**Checking every model before adding a spend cap**

A priced model on the main agent is not enough for a capped session to be created. Claude Managed Agents also looks at the advisor in the agent's multiagent configuration and at each agent named under `predefined_agents` in `subagents` or `workflows`. Should even one of them run on a model with no public list price, the create request gets a 400 reporting that no list price is available for it. The reason is that spend the platform cannot price cannot be measured against the beta session `budget`.